To read about Amazon Bedrock pricing in documentation form, written by AWS, stay inside the Bedrock user guide on docs.aws.amazon.com. Anyone calling Claude models through Bedrock can open https://docs.aws.amazon.com/bedrock/latest/userguide/bedrock-pricing.html for that purpose. The document at that link is known as the Bedrock pricing guide.